An app that enters Zoom meetings through the Electron Meeting SDK may handle an attendee flow or a host start flow, and some fields are specific to the role involved. Those role-specific fields should be normalized for the attendee flow versus the host start flow. The instruction is the second of three operational checks in the Join Meeting Pattern, an example that the partner-built Zoom plugin for Claude carries in the anthropics/knowledge-work-plugins GitHub repository.